**`No such tool available` right after resuming a Claude Code session**

The `No such tool available` error can relate to timing in a resumed Claude Code session. Just after you resume, an MCP server may still be on its first connection attempt when Claude calls one of its tools. Claude Code then waits for the server, and it returns the error only if the tool still isn't available when the wait ends. Before v2.1.284, there was no wait and such a call failed at once.